A product marketer wants his demos populated with example data and is comparing options in Claude. Having read that one plugin can put demo data into a product demo, he wants to see which of its tools carry that theme in their names.

Reprise, whose Claude marketplace listing says it injects demo data and captures screens to create interactive product demos, shows seven tools prefixed `injection_`:

```
injection_adapter_read
injection_adapter_write
injection_capture_analyze
injection_capture_build
injection_capture_inspect
injection_dataset_add_sources
injection_dataset_create
```

The second word splits them into three small sets. Two are adapter tools (read and write), three are capture tools (analyze, build and inspect), and two are dataset tools (add sources and create). The other tools on the Reprise listing use the `clone_` prefix, so these seven are the full injection group shown there.